Writing style and design quality call for human judgment, so a skill aimed at either is better assessed qualitatively than by forcing pass/fail assertions onto it. Where assertions do fit, each one should be something that can be verified objectively, and its name should be descriptive enough that a quick look at the benchmark viewer tells a person what was checked. Both pieces of guidance come from skill-creator, the skill for creating, improving and measuring skills in Anthropic's claude-plugins-official repository on GitHub.